"Select" and "Select all" on the web version of Claude let users of consumer products, such as Claude Free and Claude Pro, delete several conversations together. In recent chats, the user first opens the library's "Chats" tab or sets Type to "Chats" (on Recents if tabs are shown), which keeps "Select all" from picking artifacts too. The user then hovers over a conversation, clicks "⋮" and "Select," and either ticks the checkboxes on the left of other conversations or clicks "Select all" at the top. Clicking "Delete," then "Delete" again in the confirmation prompt, removes them.